# Organization type and feature availability

Anthropic distinguishes Claude Enterprise organizations, which use claude.ai, from Claude Platform organizations, which use the Claude Console. Some administrative features serve one type and some serve both, so the type of organization is the first thing to establish when planning an integration. Three features from October 2026 illustrate the differences.

The Claude Tag API belongs to Claude Enterprise alone. It entered beta on October 23, 2026, and requires the `experimental-claude-tag-2026-10-21` beta header. Through the endpoints under `/v1/organizations/claude_tag/`, a program can read and change Claude Tag settings on Slack channels and Slack workspaces. It can also ask which settings apply in a given channel, see where each of those settings comes from, and attach Access bundles. Authentication uses an Admin API key, which the organization's primary owner creates in claude.ai with either the `read:claude_tag` or the `write:claude_tag` scope. A Claude Platform (Claude Console) organization cannot use this API.

Inference hooks show a different point: a feature's release stage can be tied to an organization type. They left beta for Claude Enterprise organizations on October 20, 2026.

The Usage and Cost Analytics API covers both types. Launched in beta on October 29, 2026, it takes the `analytics-usage-cost-2026-08-24` beta header and reports token usage and cost through `/v1/organizations/analytics/usage` and `/v1/organizations/analytics/cost`. A company with one Claude Console organization and one Claude Enterprise organization can therefore use the same API to report on each, while its Claude Tag automation can target only the Enterprise organization.